The text editor tool on the Claude API is useful for adding material to a code base as well as repairing it. One example use is documentation generation, in which a supported model such as claude-opus-5-6 is asked to add docstrings, comments or README files. Another is test creation, in which the model writes unit tests that rest on its analysis of the implementation. The tool lets Claude view, create and edit text files, with the developer's application executing each command.